**Q: I've got a pilot of about 6,000 cells and a full atlas of 150,000. Am I right that I shouldn't use the same scVI architecture for both?**

That matches the advice in the scvi-tools troubleshooting guide from Anthropic's Bio-Research plugin (anthropics/knowledge-work-plugins), which suggests adjusting model size to data size as one fix when training doesn't converge. For small data, under 10k cells, it gives a smaller model with 10 latent dimensions, one layer and a dropout rate of 0.2. Large data, over 100k cells, can use a larger model with 30 latent dimensions and two layers. Your pilot falls in the first group and your atlas in the second.

```python
# Small data (<10k cells): smaller model
model = scvi.model.SCVI(adata, n_latent=10, n_layers=1, dropout_rate=0.2)

# Large data (>100k cells): can use larger model
model = scvi.model.SCVI(adata, n_latent=30, n_layers=2)
```